OAuth authentication is not supported on Claude Platform on AWS. Requests to the platform authenticate with SigV4 or with an API key. Signing in with Claude, a beta feature, is also among the capabilities not currently available there. A developer who wants an app to support signing in with Claude should create that app in an organization on the first-party Claude API.